A client ID, a name, a logo, a homepage, and redirect URIs all belong to one registration in Claude Platform OAuth, which is in beta. That registration tells `auth.claude.com` which product is involved, and it is called the OAuth app. It resides in your company's organization account with Anthropic, known as a Claude organization. Customers that link for billing have Claude organizations as well.